Deploying or updating infrastructure, tearing it all down, and learning the tool through real examples are the three jobs covered by the commands of one Claude marketplace plugin. None of these commands runs unless the user types it. In that order they are `/turf:up`, `/turf:destroy` and `/turf:guide`, and they come with Turf, the self-hosted infrastructure-as-code plugin used from Claude Code.